"See what Claude learned about you" is a button offered after a memory import from another AI provider into Claude. Clicking it starts a new conversation with the prompt "I updated my memory. What did you learn about me?" The updated memory itself appears shortly after the import is complete. Imports are experimental, so Claude may not always incorporate the imported memories successfully.